Suppose the layout of a plant's stored daily history is revised one day, and the engineer who maintains the dashboard has to decide what happens to rows written earlier. The claude-for-manufacturing plugin in Anthropic's claude-plugins-official repository has a rule ready. Each pulse day record, the per-site daily row emitted by `morning-plant-pulse`, carries a required integer that identifies the version of the contract:

```yaml
contract_version: 1
```

The contract is at version 1. A reader that meets a record with an older `contract_version` reads the fields that it knows and treats the rest as absent, following the README of the plugin's `shared/contracts` folder, which holds the rules for every contract. Older records thus remain readable. The contract also says that nothing on a record is added later by a reader, since the producer writes every field at emit time.